**The Hostinger Connector plugin for Claude Code**

The Hostinger Connector is a plugin listed in the Claude plugin marketplace. Its purpose is to let a person deploy, manage and monitor Hostinger services directly from Claude Code, without leaving the coding environment. The listing names eight service areas: Websites, Domains & DNS, Ecommerce, Email, Email Marketing, WordPress, Subscriptions & Payments, and VPS.

The plugin works by connecting Claude to an MCP (Model Context Protocol) server, which supplies the tools that Claude uses to act on Hostinger services. This server is Hostinger's own and it is remote. As a result, the user's machine needs nothing installed for it. Node.js is not required, npm is not required, and no local server has to run.

Access to the Hostinger account can be granted in either of two ways. One is a browser sign-in using OAuth, which happens the first time the plugin is used. The other is to set a `HOSTINGER_API_TOKEN`, a token that the user obtains from hPanel.

The VPS (virtual private server) area shows what managing and monitoring mean in practice. Through the plugin, Claude can operate Hostinger VPS servers, and it can control three things in particular: their firewalls, their snapshots and their monitoring. These operations are requested from Claude Code, the same place where the user ships sites and apps, manages domains and DNS, and runs WordPress.